The marketing coordinator at an investment advisory firm has a draft quarterly newsletter on her desk and a social post still unwritten. Both will be read by clients, and she wants the wording to follow the regulator's rules for advisers.

Claude for Financial Advisors, a plugin for Claude Cowork, includes a skill named `compliance` for this work. It writes or reviews any client-facing message or material to the SEC rules that govern investment advisers. Because it handles both directions, she can hand it the finished newsletter for review and ask it to write the post. The formats it covers are emails, letters, newsletters, social posts, website copy, presentations, reports and proposals. The plugin is for financial professional use only, and its output is not investment, legal, or tax advice.